# Worked example: building a query in Canopy's filter syntax

The build plan for Canopy, the JIRA-like app specified in Anthropic's archived repository anthropics/riv2025-long-horizon-coding-agent-demo, defines two levels of search. Global search opens with Cmd+K, runs as the user types (debounced by 200ms), highlights matched text, and groups results under Issues, Projects and People. Advanced search adds an input for a JQL-like query language, with a syntax help tooltip, recent searches and the option to save a query as a filter.

Suppose a team lead wants the unowned bugs in the current sprint of the project whose key is CAN. Fields such as project, type, status, priority, assignee, sprint, epic and labels are matched with `=`, and `AND` joins conditions:

```
project = "CAN" AND type = Bug
```

Two special values narrow this further. `EMPTY` on assignee means unassigned, and `ACTIVE` on sprint means the current sprint:

```
project = "CAN" AND type = Bug AND assignee = EMPTY AND sprint = ACTIVE
```

To keep only issues that are either high priority or large, the lead groups an `OR` in parentheses and uses a numeric comparison. `ORDER BY` with `ASC` or `DESC` sorts the result:

```
project = "CAN" AND type = Bug AND assignee = EMPTY AND sprint = ACTIVE AND (priority = High OR storyPoints > 5) ORDER BY created DESC
```

The specified syntax also has a `NOT` operator, full-text search written `text ~ "search term"`, relative dates such as `created >= -7d`, and absolute dates such as `due < 2024-01-15`. Once the query is right, saving it as a filter makes it reusable.